"We think about two hundred patients should be enough," a cardiologist tells his co-investigator, who replies that nobody reviewing the plan will accept a guess. The NIH Phase 2 and 3 protocol template, `FDA-Clinical-Protocol-Template.md` in the clinical-trial-protocol skill of Anthropic's anthropics/healthcare repository, spells out what a reviewer needs instead.

Section 9.2, Sample Size Determination, asks for the number of participants to recruit, to screen and to enroll so that the study has adequate power to test its key hypotheses. A single headcount does not satisfy it. The template also asks for all the information needed to validate the calculations, and to judge whether enrolling and following that many participants is feasible. The cardiologist therefore writes down the figures for recruitment, screening and enrollment, together with the inputs that let someone else check the arithmetic and assess whether the numbers can be reached.